Is the connection broken, is the certificate wrong, or is your MCP server the problem? For an MCP tunnel in Claude Enterprise, a small set of log commands answers that question. You run them against every install of the tunnel stack, with `kubectl` for Helm deployments or `docker compose logs` for Docker Compose deployments. A research preview tunnel in claude.ai needs release 3.0.0 or later before this method applies to it.